A **resource** in the Model Context Protocol (MCP), version 2026-07-28, is data that a server exposes to clients so that it can serve as context for a language model. Files, database schemas, and application-specific information are typical examples. The protocol standardizes how servers expose this data, and it identifies every resource uniquely by a URI as defined in RFC 3986, such as `file:///project/src/main.rs`.